At a car-rental firm, helpers comparing damage reports occasionally pause until a branch manager supplies a detail. One manager answered after lunch, and the helper that had asked was already gone.

This is expected in Claude Managed Agents (beta). The helpers are threads of a dynamic workflow run, and the server archives each of them no later than the end of the run. It may do so sooner: as soon as the thread returns its result, or once the run finishes with it. If the thread is still running or waiting on the client at that moment, the server stops it first, and any call from it that still waits on the client is void.

The app shouldn't assume an open request stays answerable. An archived thread has status `terminated`, so when `session.thread_status_terminated` arrives on the primary stream for that `session_thread_id`, the pending question can be withdrawn from the manager's screen.